Kofi, a QA engineer, wants to split a flaky-test discussion out of a release thread in a public Slack channel. His plan is to create an empty new thread first and think about instructions for Claude afterward.

The `!fork` command in Claude Tag, which is Claude in Slack, doesn't work in that order. It requires a prompt, the text written after the command. That prompt is what launches the new thread, and Claude begins working on it there immediately. Kofi should therefore decide on the first task before he sends anything:

```text
@Claude !fork summarize what we know about the flaky login test
```

He posts this inside the release thread, where Claude is already taking part. Since no channel is named, the new thread opens in the same channel, with Claude already at work on the summary he asked for.